**Q: I teach in Texas. Am I right that Anthropic's lesson differentiation skill will use my state's social studies standards instead of something generic?**

Yes. The social studies reference for the `k12-lesson-differentiation` skill, in Anthropic's k12-teacher-skills repository, starts from the point that social studies standards are state-specific. When a teacher names a state, or one was established earlier in the conversation, Claude is instructed to use that state's framework as the primary reference for content scope. For Texas that means TEKS; the other examples given are the California HSS Framework and New York Passport to Social Studies. If no state has been named and none can be inferred, the instruction is to ask the teacher.